**`BetaComputerLeftClickInput` (Claude API, beta Messages)**

`BetaComputerLeftClickInput` is the input object of `left_click`, a mouse action in the Claude API's beta computer toolset. It describes a click of the left mouse button at the specified (x, y) pixel coordinate. When `coordinate` is omitted, the click lands at the current cursor position. The object appears as the `input` of a `BetaComputerLeftClickToolUseBlock`:

```
BetaComputerLeftClickToolUseBlock
  input: BetaComputerLeftClickInput
  name: "left_click"
  toolset_name: "computer"
```